PLAN.md for the support-desk example in anthropics/single-agent-loop-kit, dated 2026-10-08, lists the glue (routers, classifiers, planners, context passing) that goes away as subagents fold into the main agent. The list includes the `delegate` tool and its enum of specialists, the "write the final reply from their summaries" step with its brief/summary hops, and the router's team rules about routing order. It also includes `run_subagent` and the per-agent loop, with one exception: these stay only for diagnostics as a tool.